An organization rolling Claude out to employee computers has three controls: deciding when version updates are tested and approved, automatic SSO (single sign-on) authentication on managed devices, and pre-approval of the locally installed desktop extensions a team may access. Macs use PKG installers and Windows machines use MSIX installers. These make up the standard enterprise deployment support in Anthropic's Claude desktop app.